**We're building a clinical app that handles patient health records. Can the Claude API process that data, and do we have to go through sales to set it up?**

Yes, it can. The Claude API supports HIPAA-ready integrations for organizations that handle protected health information (PHI). You need two things: a signed Business Associate Agreement (BAA) and a HIPAA-enabled organization. With both in place, you can process PHI using supported API features, which Anthropic's feature eligibility table lists, while supporting your organization's HIPAA compliance.

Eligible organizations can handle setup themselves, reviewing and executing the BAA and enabling HIPAA readiness directly from the Claude Console. Use the Console for that setup only, because processing PHI through the Console interface is not covered.